**Deciding how widely a Claude Code setting should apply**

Some preferences matter to a single developer, some to one directory inside a project, some to a whole repository, and some to an entire company. Claude Code accommodates each case. A personal preference fits per-user configuration, a directory-specific one fits per-subfolder configuration, a project-wide one fits per-codebase configuration, and an organization-wide rule fits enterprise-wide policies. Those four levels are the supported places to configure Claude Code.